`BetaFederationIssuer` is the object that the Claude API's beta Archive Federation Issuer endpoint (`POST /v1/organizations/federation_issuers/{federation_issuer_id}/archive`) returns. It represents a registered external OIDC identity provider (IdP). The object records an IdP that the organization trusts for the RFC 7523 jwt-bearer grant, and its `issuer_url` must match the `iss` claim of the JWT exactly.